`/claude-security:attack-surface-analysis` is a Claude Security plugin command that examines the parts of your project an attacker can reach and proposes changes that shrink this attack surface. Start Claude Code at the root of your repository, in auto mode where that mode is available, and then enter:

```text
/claude-security:attack-surface-analysis
```